`external_storage_id` is the optional string argument of `inference_data_privacy.transcripts_storage.external` in the Anthropic Terraform provider's `anthropic_beta_workspace` resource. Its value is the External Storage ID, which starts with `estrg_`. One case differs: through Claude Platform on AWS, storage whose `provider_config.type` is `aws` uses its bucket ARN as its ID. That ARN has the form `arn:<partition>:s3:::<bucket_name>`, where `<partition>` is the partition of the bucket's region.

```terraform
resource "anthropic_beta_workspace" "example_beta_workspace" {
  name  = "Workspace Name"
  betas = ["efs-2026-10-01"]
  inference_data_privacy = {
    transcripts_storage = {
      external = {
        external_storage_id = anthropic_beta_external_storage.example_beta_external_storage.id
      }
    }
  }
}
```